Before committing a spring launch date, the product manager of a bike-shop repair-estimate agent asks engineering how stable the mechanism is that lets every shop pay for Claude with its own credential.

Those per-customer credentials come from Linked billing, which runs on Claude Platform OAuth, and Claude Platform OAuth is a Beta Service. That label means prerelease software. It is provided under the company's agreement with Anthropic, such as the Commercial Terms of Service, together with the Service Specific Terms. While the beta lasts, endpoints, parameters and behavior can all change, and the service might not be suitable for production use.

For the plan, this means that the code that refreshes tokens at `auth.claude.com` and the code that calls Claude with a shop's OAuth access token may need revising during the beta. The manager should weigh that before making shops depend on it.